An agent built on claude-haiku-4-5-20251001 or claude-haiku-5-5 can start its own sessions on a cron schedule, and so can one using claude-sonnet-4-6, claude-sonnet-5, claude-sonnet-5-5 or claude-sonnet-5-6. Opus coverage spans claude-opus-4-5-20251101, claude-opus-4-6, claude-opus-4-7, claude-opus-4-8, claude-opus-5, claude-opus-5-5 and claude-opus-5-6. Also included are claude-mythos-preview, claude-mythos-5, claude-mythos-5-1, claude-mythos-5-2, claude-fable-5, claude-fable-5-1 and claude-fable-5-2. These are the supported models for scheduled deployments, a beta feature of Claude Managed Agents.